The Adspirer plugin in the Claude marketplace manages advertising campaigns through natural language, and Google Ads is one of its four supported platforms. Its Google Ads coverage includes search campaigns, Performance Max, asset management and ad extensions. The other three platforms that Adspirer supports are Meta Ads, TikTok Ads and LinkedIn Ads.